Leaving a session triggers cleanup in a Zoom Video SDK app on macOS. The app stops its media and releases resources, which includes cleaning up both its windows and the SDK's resources. This teardown is the closing part of the macOS Lifecycle Workflow, a page in the Zoom plugin, the partner-built Claude plugin for planning, building and debugging Zoom integrations.